Before recommending a new tool to the agents she supports, an office administrator named Priya wants a quick inventory of the jobs that it handles. The agents work their sales in TurboOffice and would like to do so from Claude.

The marketplace listing for the Turbooffice plugin names these skills among its contents: account, agreement-terms, cma, contract, deal and forms. Each covers one area of TurboOffice. The account skill concerns the user's own account, and agreement-terms concerns a deal's pricing and its agreement's period. The cma skill prices a home from the sales around it, while contract handles an offer that already exists. The deal skill handles the deal itself, its clients or its photos, and forms handles forms from the brokerage's library that no other skill composes. Priya can match each agent's routine work against those six names.